Code that fetches a Safety Case's flagged messages on Claude Platform sometimes has to name a user profile in a header. Moving that code to Claude Models on Google Cloud (Anthropic managed) or Claude Platform on AWS requires dropping the header completely, because on those platforms a read that sends it fails no matter which message is requested. The header to remove from Safety Cases API (beta) message reads is `anthropic-user-profile-id`.